**Q: `prefix_binding_mismatch`: do I need to care about these before shipping on Claude Mythos 5.2?**

Yes, if your code constructs the `messages` array itself. Editing earlier turns invalidates the thinking blocks after the change on Claude Mythos 5.2, and a `prefix_binding_mismatch` entry flags that situation. To find them, run a session against `claude-mythos-5-2` with the `thinking-binding-controls-2026-08-01` beta header and `prefix_mismatch_behavior: "drop_block"`, then log `input_transformations`.

Fix every `prefix_binding_mismatch` entry the test turns up. Afterward, keep the conversation history append-only: add new turns at the end and leave earlier content as it was. That habit has a second benefit, because an append-only history keeps the prompt cache warm.